Someone synthesizing sources for a literature review, or working through a problem, can expect Claude to push back and ask follow-up questions, according to Anthropic. The company adds that Claude keeps the complexity of the material rather than simplifying it away, and that it helps the user arrive at arguments they couldn't have reached alone. Anthropic's higher education page groups these claims about Claude under the heading "Built for university rigor".